**Writing an `auth.issuers` entry, then restarting**

`auth.issuers` in the settings file registers OIDC identity providers with a self-hosted Claude Managed Agents server:

```yaml
auth:
  issuers:
    - name: okta
      issuer_url: https://login.example.com/oauth2/default
      audiences: [api://cma-server]
      roles:
        - group: cma-admins
          role: admin
        - group: "eng-*"
          role: developer
```

`issuer_url` has to equal the `iss` claim of your tokens. Restart your servers after adding the entry. These group-based `roles` aren't safe for providers such as Google and GitHub Actions, which sign tokens for all their customers under one issuer URL and so let outsiders obtain a token for your audience.